**Q: My calculator function ran. Which role do I use to send its output back through the Claude API, and how does it get tied to the right call?**

Use the `user` role with a `tool_result` content block. The Claude Cookbook recipe "Using a calculator tool with Claude" (April 3, 2024, Python SDK) builds the message this way:

```python
{
    "role": "user",
    "content": [
        {
            "type": "tool_result",
            "tool_use_id": tool_use.id,
            "content": tool_result,
        }
    ],
}
```

The link to the call is `tool_use_id`. It holds the `id` of the `tool_use` block, the block in which Claude requested the tool. The inner `content` field holds the tool's output, which in the recipe is the string that the calculator returned, such as `3689734`.